**Who bills for risk detection in self-hosted Managed Agents?**

*I told our finance team that risk detection runs on our own server, so there would be no outside charges for it. A colleague says that's wrong. We use self-hosted Claude Managed Agents. Who's right?*

Your colleague is. Risk detection reviews agent sessions by calling a model, Claude Haiku 5.5, and those calls go out through the inference provider that your server is set up to use. That inference provider bills you for the calls, so finance should expect the review charges from there.

To give them a number, ask an administrator to open the **Risk detection** page, which displays the cost of the last completed check. Checks also stop at a daily spend limit of $2,000 USD, counted at list prices.